**Easy prompts make empty tests**

A question like "How many positive integers below 500 have exactly 6 positive divisors?" suits a preserved thinking test on the Claude API, because the test needs prompts that make the model reason. On an easy prompt, a model such as `claude-opus-5-6` may produce no `thinking` block, leaving the prefix check (the test that earlier content is unchanged) nothing to examine. Verify that the first response contains one, and expect that a later turn may lack it. The mode that permits this skipping is adaptive thinking, `"type": "adaptive"`.